Marta manages an engineering team and dislikes incident notes that say a release "probably" caused a slowdown without showing the timing. She wants to know how the agent in Anthropic's "Ship Your First Managed Agent" workshop (repository anthropics/cwc-workshops) is told to connect a release to a symptom.

The workshop's `incident-triage-runbook` skill covers this in its second step. After pulling the last 6 hours of deploys, the agent lines the deploy timestamps up against two metrics, `p99_latency_ms` and `error_rate`, for the paged service, meaning the service whose alert fired. It then has to state the gap between the deploy and the moment the metric moved. The runbook's own example of that statement is "deploy 14:31, p99 moves 14:33". Marta gets both times in writing, and whether a deploy lines up determines which step the agent takes next.